The Viator app for Claude provides two tools, which its marketplace listing on claude.com names as follows:

```
get_experience_details
search_experiences
```

The app itself lets users discover and book things to do by searching Viator's catalog of tours, attractions and experiences in natural language. No other tools appear in the listing's Tools section.